**Our department's firewall blocks the Claude Science remote control connection to our cluster. Is there another way in, and can I shut my laptop while the job runs?**

Connect over SSH from the Claude desktop app. Claude Science offers SSH for servers, lab machines, and clusters when a firewall blocks remote control or when you already use SSH. It works with Linux machines and Apple silicon Macs and needs app version 18.57950 or later.

Don't shut the laptop: your computer needs to stay awake with the app open while Claude works.

SSH also gives up the protection that remote control provides. Claude runs shell commands as you, without a sandbox, so it can do anything you can on that machine, including changing and deleting files.